**Q: I'm new to this. We want to compare lots of speed fixes for our Claude API service on our eval. What happens before any comparing?**

Begin by agreeing the plan. In a measured latency search (a staged comparison of many latency changes on an eval), the plan names the levers that are in, the levers that are out and why, the budget for measuring, and the cost limit per task. A lever is simply a change that might reduce the wait.

Once that is agreed, do three things. Run the baseline, which is your current setup. Write down five decision rules. Then price the plan with the final re-run held back, meaning the fresh pass at the end that produces the numbers you report.